**I always read `unknown_error` as "server hiccup, not our doing." True for workflow runs too?**

Only partly. For a workflow run in Claude Managed Agents (beta), meaning one execution of a program the agent wrote, `unknown_error` covers two cases: the server couldn't continue the run, or the run went over one of the server's other limits on workflows. An oversized workflow can therefore be behind it.

"Other" is relative to the limit on the agents that a workflow starts. Going over that one has a dedicated type, `thread_limit_error`. Both types show up inside an `error` result on `workflow_run.status_ended`:

```json
{"type": "error", "error": {"type": "thread_limit_error", "message": "..."}}
```